**One label for programs, another for people: MCP implementation naming**

An end user looking at a UI needs a human-readable label that makes sense without knowledge of domain-specific terms, while programs need an identifier for logical use. The Model Context Protocol (MCP) 2026-07-28 schema separates the two when describing an implementation. In the `Implementation` interface, the end-user label is the optional `title`, and the programmatic one is the required `name`, which earlier specs used for display and which still fills in if no `title` is given.